A structured, three-step approach to adopting AI in retail came out of Anthropic's work alongside retail leaders, according to the foreword of its guide "The enterprise AI transformation guide for retail." The foreword gives three company names as examples, introducing them with the word "like" rather than as a complete list. Those companies are Shopify, L'Oréal, and Lotte Homeshopping.